**What does a new teammate already know?**

*I'm new to agent teams in Claude Code. I've been chatting with the lead for an hour about our architecture. When it spawns teammates, do they get all of that?*

They don't. The conversation history of the lead, the session coordinating the team, stays with the lead. Every teammate starts in a separate context window of its own. At spawn it picks up the project context any regular session would load, meaning CLAUDE.md, MCP servers, and skills, and it receives the spawn prompt that the lead writes for it. Anything from your hour of discussion that a teammate needs should go into that spawn prompt. Agent teams are experimental and need `CLAUDE_CODE_EXPERIMENTAL_AGENT_TEAMS=1`.